A designer tells the helpdesk that her remote session's tool calls are not reaching her desktop. Omar, on duty, wants the cause without guessing.

In the Compliance API's remote session messages endpoint (`GET /v1/compliance/apps/sessions/remote/{claude_remote_session_id}/messages`), a `type: "control"` block with `subtype` `remote_tool_result` means the server refused a request meant for the user's computer. Its `code` says why:

- `no_approval`: no matching approval was found.
- `policy_refused`: a policy, setting or limit disallows it.
- `trusted_device_required`: a trusted device was not confirmed.
- `unbound`: a linked computer was not confirmed.
- `tool_host_no_live_grant`, `bind_surface` or `not_served`: the server could not send by this route, and the session can have another.
- `serving_disabled`: the server was not sending requests then, or the request was canceled.
- `invalid_request` or `unsupported_protocol`: the server could not read the request.

More codes may be added.